The **Scheduled tasks** setting lets an owner of a Claude Enterprise organization stop new cloud scheduled task runs for every member by turning it off. It sits in claude.ai under **Organization settings**, on the Capabilities settings page, in the **Remote sessions** section. One exception remains: scheduled tasks that belong to Claude in Slack can keep running.